The last entry in the fast decision tree of the Meeting SDK Unreal 5-Minute Preflight Runbook concerns random event behavior. The runbook, which belongs to the Zoom plugin in Anthropic's knowledge-work-plugins repository, attributes this symptom in a Zoom Meeting SDK integration to event listeners that were attached multiple times or detached too early.